**`upstream.tls.ca_file` and its sibling setting**

`upstream.tls.ca_file` points the proxy of a Claude Enterprise MCP tunnel at a certificate authority (CA) bundle mounted in the proxy's container. Use it when an `https://` route relies on a private CA that isn't in the proxy's image. For a public CA, or one that you added to the image, set `upstream.tls.include_system_cas` to `true`:

```yaml
upstream:
  tls:
    include_system_cas: true
```

Each dot in a setting's name is one level of nesting. Because every route shares these settings, leave existing CAs in the bundle and reuse an `upstream` key that's already present.